`name`, `input` and `id` are fields of the `tool_use` block that Claude returns in a Messages API response when it calls a client tool (one that the developer's application runs). `name` identifies the tool, `input` holds the arguments, and `id` is later sent back as `tool_use_id`. With the Python SDK:

```python
tool_use = next(block for block in response.content if block.type == "tool_use")
print(f"Claude called {tool_use.name} with {json.dumps(tool_use.input)}")
```

In an example where `claude-opus-5-6` was asked about San Francisco's weather, this printed `Claude called get_weather with {"location": "San Francisco, CA"}`.